`stop_reason` with the value `"tool_use"` in a Claude API response signals that Claude has determined a tool is needed for the query. At that point Claude has already constructed a tool use request, which carries the tool name and the input for it. This meaning appears in the reference answers of the evaluation set in the Claude Cookbook's retrieval augmented generation guide, published July 2, 2024.